At 14:20, a developer for a climbing-gym chain's membership assistant copies new certificate files to a host. Scanning the logs, he spots a reload message stamped 13:55 and nearly moves on.

That line proves nothing about the new files. While replacing the certificate authority (CA) of a supplied server certificate on a Claude Enterprise MCP tunnel with Docker Compose, run this command in the install's deployment directory:

```bash
docker compose logs --since 1h mcp-proxy
```

The `TLS certificate reloaded` line shows that the host has stopped serving the old certificate only when its time is later than the moment you copied the new files. A one-hour window can include earlier reloads, so compare the times. Here, the line must be dated after 14:20. A host also qualifies if you created its containers again after the copy. Continue only when each host meets one of those two conditions.